Pasting a key into a SIEM forwarder's configuration file, or committing it to a repository, is the wrong way to feed Claude activity events into a monitoring tool. For a Claude Console organization, the key that pulls the Compliance API Activity Feed is also the key that manages the organization through the Admin API. It belongs in a secrets manager, with the care given to production database credentials. This dual-purpose credential is the Console Admin API key.